# What an incognito chat in Claude is

An incognito chat is a temporary conversation with Claude. It differs from a regular chat mainly in what it leaves behind: the conversation is not saved to the user's chat history, and it is not saved to Claude's memory. The feature is not reserved for any tier. Users on the Free, Pro, Max, Ultra, Team, and Enterprise plans can all start incognito chats.

For people who use Claude's memory, the separation runs in both directions. Starting an incognito chat does not bring in Claude's existing memory, so the conversation begins without what Claude has remembered from earlier work. Afterward, the incognito chat is not included in future memory entries, so later conversations will not pick up its content through memory.

Incognito chats are also not used for training.

The word "temporary" needs careful reading, because staying out of chat history is different from being deleted at once. Incognito chats are retained for 30 days by default. They can be kept longer in accordance with an organization's custom data retention setting, which is available for Enterprise plans.

| Question about an incognito chat | Answer |
|---|---|
| Saved to chat history? | No |
| Uses existing memory? | No |
| Included in future memory entries? | No |
| Used for training? | No |
| Retained? | Yes, 30 days by default, or longer under an organization's custom data retention setting (Enterprise plans) |
| Which plans? | Free, Pro, Max, Ultra, Team, Enterprise |